An online furniture retailer runs its shopping assistant on Amazon Bedrock and plans a second deployment on Microsoft Foundry. The developer wonders whether the logic for replies that get halted midway for safety reasons is needed in both places.

It is. Streaming refusals, where a safety classifier stops Claude's response while it streams, are stable on all of these platforms:

- Claude API
- Claude Platform on AWS
- Amazon Bedrock
- Amazon Bedrock (bedrock-runtime)
- Claude Models on Google Cloud, both Anthropic managed and Google managed
- Microsoft Foundry

On each one, the Messages API has streaming refusals available for all models, always on, and the stream ends with `stop_reason` `"refusal"`. Both deployments should therefore check the stop reason. Managed Agents is the exception in status: its streaming refusals are in beta, on the Claude API and Claude Platform on AWS.